At 2 a.m. an alert flags a suspicious agent session at a hosting company, and the on-call responder does not read it until morning. What happens in those hours? Anthropic's Zero Trust for AI agents guide argues that detecting an anomaly matters only if the response comes quickly enough to contain the damage. Manual response creates delays, and during them a compromised agent keeps operating. Automated response limits exposure by acting immediately, with actions ranging from terminating sessions to revoking credentials at machine speed. The guide pairs this with a rule about who decides what: automate the bookkeeping around incidents, not the decisions, which leaves containment, disclosure and customer-comms calls with humans.